The bill for a game studio's player-feedback digest keeps climbing. Its agent, on `claude-opus-5-6`, delegates to copies of itself that read long forum threads and pull out complaints, so the large model is paid to do all of the reading. In a Claude Managed Agents (beta) multiagent session, delegated research of this kind consists mostly of searching, reading and extracting. It consumes many input tokens and asks for little hard reasoning, which makes it a fit for a cheaper model.

The better division keeps the large model as coordinator, the agent that delegates, and spends its tokens on planning, checking and synthesis. A small current-generation model such as Claude Haiku 5.5 does the bulk reading as a second agent listed in the coordinator's roster. For the studio, the worker extracts complaints from threads, and the coordinator verifies them and writes the digest.